**Code review: bands.yaml for CI test failure rate**

A platform engineer submits the tier config for a Claude monitoring loop, following Stage 6: Maintain of Claude Academy's AI-native SDLC playbook. In this loop, a script invokes Claude when a metric breaches a band measured in standard deviations (σ) above its mean.

```yaml
metric: ci_test_failure_rate
baseline: rolling_30d
rules: western_electric
tiers:
  1sigma: { action: log }
  2sigma: { action: diagnose,
            tools: "Read,Grep,Bash(gh run view *)" }
  3sigma: { action: propose,
            routes: [pull_request, runbook:rollback-deploy] }
```

**On `rules: western_electric`.** Keep this line. These rules, taken from a quality control handbook published in 1956, flag four of the last five readings above 1σ or eight consecutive readings above the mean. They expose slow drift that may never cross 3σ. A drift rule is treated as 2σ, so it lands in `diagnose`.

**On the tiers.** They match the playbook. The script only logs at 1σ, and it invokes Claude read-only to diagnose at 2σ. At 3σ Claude may act, and the two routes limit it to a PR into the review gate or a pre-approved runbook. The file belongs in version control, as submitted.

**On the author's question, "Could Claude decide when a reading is abnormal?"** No. Detection stays entirely deterministic, with no model involved. The script typically computes mean and standard deviation over a rolling window, applies Western Electric or similar rules so that it catches drift as well as spikes, and calls Claude only after a breach. Please make sure that the script is version controlled and unit tested.

**On reuse.** The playbook applies this same file to a production metric by changing only the first line to `metric: status_5xx_rate`.